**The reserved test identity a Claude Tag gateway must accept**

While connecting your gateway (the service between Claude Tag and your internal systems), the console expects 401 or 403 for a token that is valid except for a subject outside your organization, and 2xx for a token naming a reserved test identity inside it. A different status on either request means failure. Add that test identity yourself if the gateway allows only exact subjects; checking by subject prefix or by the `tenant` claim already admits it. In both setups, give it no service mapping. Anthropic uses this identity solely for the connection check and calls it the **Control subject**.